**Lab Exercise: Timing a Cooking Assistant Built on the Claude API**

**Aim.** Measure latency in a hands-free recipe helper and list what might explain the readings. Latency is how long a model takes to respond, counted from the moment a prompt is submitted until the generated output is received. Lower values mean quicker responses, and that is crucial for interactive experiences like this one, as it is for chatbots and real-time applications.

**Setup.** The helper uses retrieval augmented generation (RAG). When a cook asks a question, two things happen in a fixed order:

1. Recipes relevant to the question are retrieved from the knowledge base.
2. Those recipes go to the model together with the cook's original question.

In this lab the application does the lookup. The model is not required to fetch the data in RAG, though it can when given tool use and a retrieval function.

The retrieved recipes land in the context window, the text that a model can refer back to while it generates. This acts as working memory and is a different thing from the corpus the model was trained on. A larger window accommodates longer, more complex prompts. A smaller one might restrict long prompts or weaken coherence as a conversation stretches on.

**Procedure.** Time each run, changing one variable at a time:

| Run | Change | Factor tested |
|---|---|---|
| A | One recipe versus eight | Prompt complexity |
| B | "Give the oven setting" versus "Plan a three-course menu" | Response complexity |
| C | Wired connection versus weak wireless signal | Network conditions |

**Write-up.** Runs A to C cover only some of the factors that can affect latency. Model size and hardware capabilities can also play a part, so mention both when interpreting the results.